A crop tool for Claude Fable 5.1 returns a chosen region of an image, cropped and enlarged. With that closer view, the model can examine specific details in more depth, which is useful on complex visual inputs such as dense charts. The tool also scales test-time compute (the computation spent while the model works on a request) with image tokens.